For a quarterly review, a finance partner has been making one request per day for three months and stitching the results together by hand. One call can do the job.

The Claude API's Get Plugin Usage endpoint (`GET /v1/organizations/analytics/plugins`, beta organization analytics) has a range-rollup mode, like the `/skills` endpoint. Sending `starting_date` turns it on, and the response then holds one row per entity aggregated over the whole range. The value is a UTC date in YYYY-MM-DD format, is inclusive, and can be no earlier than 2026-01-01. A request uses either `date` or `starting_date`, never both, so the single-day parameter has to go.

```
GET /v1/organizations/analytics/plugins?starting_date=2026-01-01&ending_date=2026-04-01
```

Because `ending_date` is exclusive, this covers January through March. The API key needs the `read:analytics` scope.